Months after a pilot ended, a research software engineer at a university lab needs to see how a retired environment was configured, because a new project wants a similar setup. The environment was archived, and he wants it to appear when he lists environments through Terraform.

The `anthropic_beta_environments` data source, part of the Anthropic Terraform provider (public beta), has an optional Boolean argument for this case. `include_archived` includes archived environments in the response, so he sets it to `true`:

```hcl
data "anthropic_beta_environments" "with_retired" {
  include_archived = true
}
```

The archived entries come back in the read-only `items` list. He can tell them apart by `archived_at`, which holds an RFC 3339 timestamp for an archived environment and is null for one that is not archived.